**Q: I'm nervous about live sharing in Claude Data. Doesn't it basically hand viewers my whole warehouse connection, so they could run whatever they like?**

No, it's narrower than that. Live sharing, the Claude Data beta feature that shows people in your organization a dashboard's results from your connections, is limited to the exact queries the dashboard needs. Those queries can't change unless an editor approves the change.

What viewers do get is the results of those queries, including saved results. Since live sharing runs on your access to the data source, anyone you share the dashboard with sees them even without access to that source. Review the dashboard before you share it live. Each chart shows its query, so you can see exactly what it's counting.